**Q: To save money on a Claude migration, shouldn't the eval search begin with the smallest model and climb until something passes?**

The model × effort cost walk runs the other way. It enters at low effort on the highest cost-plausible new-generation tier. Starting from the bottom-left corner leaves two uphill directions after a fail, with no way to choose short of probing both. When a cell clears your quality floor, do three things: record it as the incumbent with cost c*, drop that tier's higher-effort cells, and step down one tier. From then on, enter only cells whose projected cost is under c*. If the passing margin is inside the eval's noise bar, rerun the cell before recording it as incumbent.